**A rescaling step that turns wrong after changing Claude models**

Code that multiplies Claude's x values by 1075/924 and its y values by 1520/1307 correctly maps boxes onto a 1075×1520 scan, provided the model shrank that scan to 924×1307 under a 1,568-token budget. Send the identical scan to a model with a 4,784-token budget and the multiplication pushes boxes off target: the scan's 2,145 visual tokens fit, no resize happens, and the coordinates already match the original. What separates the two cases is the model's resolution tier, standard in the first and high-resolution in the second.